The web interface is the second step of integrating Claude into a support workflow. It is a user-friendly web UI (user interface) through which customers interact with the Claude-powered agent. It follows the first step, the API wrapper, in which the chatbot's code is wrapped into an HTTP service with a tool such as Flask or FastAPI. The two steps together form the suggested approach to deploying Claude as a real-time support chatbot.